**Choosing the sender for a retry that redeems credit**

Before a fallback handler resends a refused Claude request with its credit token, it should settle two questions: which workspace received the refusal, and which credentials the refused request used. The retry has to go out from that workspace and with those credentials. Doing the first clears `fallback_credit_token: does not belong to this workspace`, and doing the second clears `fallback_credit_token: does not belong to this organization`. Both are 400 `invalid_request_error` responses of fallback credit, the Claude Platform beta behind the header `fallback-credit-2026-07-01`.